**Questions in the EFS setup prompts**

The setup prompts for Enterprise Frontier Safeguards (EFS, in beta) in Anthropic's Verification Portal ask a Claude Platform company two things about each organization: how it is used (internal use or customer use) and whether it processes PHI (protected health information). An organization must be linked to the company before it can use EFS, so a missing link option matters. When the prompts neither offer to link an organization that the company needs nor give a reason, the company should contact support.